**Q: In the Eval-Driven Agent Development workshop, the environment YAML only gets an `id` and no `version`. Is that correct?**

That is correct. According to the workshop's CLAUDE.md in anthropics/cwc-workshops, environments in Claude Managed Agents are not versioned, whereas agents are. After the environment is created with the `ant` CLI, `workshop-pptx.environment.yaml` therefore receives just the returned `id` as an extra key at the top of the file.

The agent file, `resources/agent.yaml`, is treated differently. It receives both values from the response, the `id` and the `version`:

```diff
+ id: agent_abc123...
+ version: 1
  name: workshop-pptx-01-polish
```